A documentation tool asks an agent to produce a whole product manual in one go. The turn ends early with `tool_use_limit_reached_error`, though the agent made nowhere near hundreds of tool calls.

Self-hosted Claude Managed Agents uses this error for two causes, and the start of the message identifies this one. A message that begins with `This turn stopped because 5 model responses` means that replies ran out of room during a tool call. The other cause is 500 consecutive tool-calling replies with no answer from a worker or client between them.

When replies ran out of room, ask for the work in smaller pieces. The developer sends a `user.message` to continue the session and requests one chapter at a time instead of the full manual.